Consider a Slack channel that stores `false` for `enabled`, so Claude is off there. Once that stored value is removed, the channel follows what it inherits, which can switch Claude on. Something similar holds for a stored `restrict` guest policy: without it, Claude may be able to reply while a Slack guest is in the channel. Both results come from clearing a setting, done by sending `null` (`None` in Python) through the Claude Tag API, a beta for Claude Enterprise organizations only.